**Q: In what order am I supposed to call the Zoom Probe SDK methods?**

The Probe SDK preflight runbook in the partner-built Zoom plugin, found in Anthropic's knowledge-work-plugins repository, gives a five-step lifecycle order:

1. `requestMediaDevicePermission()`
2. `requestMediaDevices()`
3. `diagnoseAudio(...)` / `diagnoseVideo(...)`
4. `startToDiagnose(jsUrl, wasmUrl, config, statsListener)`
5. `stopToDiagnose*` and `cleanup()` on exit

Permission comes first and the device request second. The audio and video diagnostics follow, then `startToDiagnose` with its JS URL, WASM URL, config and stats listener. On exit, the stop calls and `cleanup()` finish the sequence. The runbook notes that API and option naming can drift by version, so validate these method names against the current Probe SDK reference.